A city bike-share operator shows riders short station tips that Claude generates in a nightly job. Riders pay nothing for them and never type a prompt, so the developer is inclined to call this in-house work when the enrollment form asks.

In the Verification Portal, which can ask this before a company accepts the terms for Enterprise Frontier Safeguards (EFS, in beta on Claude Platform), the tips count as **Customer use**. That option applies when people outside the business use the product or service, even if it's free or end users can't prompt the model. **Internal use** means only the company's own team uses Claude, as with coding help. The answer can take effect immediately. Switching to **Customer use** ends access that's only for internal use and can block some requests, and only support can switch it back.